An offer letter went out through Docusign last week, and Hollis, a recruiter at a catering company, has heard nothing back. Hollis also suspects that one name on the list of people it went to needs changing. Does the contract add-on for Claude have anything for the people who receive a document and for nudging them?

The Docusign plugin for Claude includes three recipient and reminder tools:

```
listRecipients
updateEnvelopeRecipients
sendReminder
```

Going by their names, they match Hollis's concerns in order: listing the recipients, updating the recipients on an envelope, and sending a reminder. The plugin's page in the Claude marketplace shows them among its 24 tools, by name only. Hollis can see the list at claude.com/marketplace/plugins/docusign and use the "Add to Claude" button on that page to get the plugin.